A developer at an online tutoring company is drawing his own meeting window inside a Windows app instead of using Zoom's standard one. Events arrive in ways he can't follow, and with dozens of guides available he doesn't know where to begin.

The zoom-meeting-sdk-windows skill, in the partner-built Zoom plugin of Anthropic's knowledge-work-plugins repository, names a starting point: the SDK Architecture Pattern document at `concepts/sdk-architecture-pattern.md`. The skill calls it the fastest way to understand how the Zoom Windows Meeting SDK fits together and says to read it first when debugging custom UI or event flow issues. According to the skill, every feature follows the same 3-step pattern, controllers are singletons and event listeners use the observer pattern. Reading that document first gives him the overall design before he traces individual events.